**Q: How can I tell whether the chatbot in the Claude Cookbook's MongoDB RAG example really used the retrieved articles when it picked a stock?**

The sample answer says so itself. In the Python tutorial "How to build a RAG system using Claude and MongoDB" (March 6, 2024), whose code calls `claude-opus-5-5`, the query is "Give me the best tech stock to invest in and tell me why". Claude's printed reply opens with "Based on the information provided in the article titles and descriptions" and selects Alibaba Group Holding Limited. It cites a specific article for that choice: "Top 10 Technology Stocks to Buy in 2023 According to Ray Dalio". That same title is the first entry in the printed source information, the list of articles that the MongoDB vector search returned as context.